**Cancelling a self-hosted session container in TypeScript**

When SIGTERM or SIGINT reaches a per-session container in a Claude Managed Agents (beta) self-hosted environment, the TypeScript entrypoint should respond by calling `controller.abort()`. The SDK worker installs no signal handlers, so the entrypoint registers them with `process.once`. Passing `controller.signal` as the `signal` option links the abort to the worker, which runs the claimed work item through `new EnvironmentWorker(...).handleItem()`.

```typescript
const controller = new AbortController();
for (const name of ["SIGTERM", "SIGINT"]) {
  process.once(name, () => controller.abort());
}

// client: the Anthropic TypeScript SDK client
const worker = new EnvironmentWorker({ client, workdir: "/workspace", signal: controller.signal });
await worker.handleItem();
```